The coordinator of a Claude trial at an insurance company plans to hear from the participating teams only at the end, in one final meeting. Anthropic's Claude adoption roadmap for financial firms recommends weekly check-ins with pilot teams instead. Its reasoning is that these teams surface edge cases fast, and the organizers want to hear about them while they are fresh and in time to course-correct before a wider rollout.

The roadmap lists another pilot-phase action for him: demo wins to adjacent teams. It also describes what he can expect to see during this phase, namely measurable time savings, champions (the pilot users) building and scheduling custom skills, and pull from other teams. He puts a weekly meeting on the calendar, asks each team to bring the odd cases it hit, and invites neighboring departments to see the results that went well.